A data steward at a utility company has been asked to give leadership a written account of how reliable the customer records are. A loose set of observations will not do. She enters this in Anthropic's Data Analyst plugin:

```
/analyze Prepare a data quality assessment of our customer table -- completeness, consistency, and any issues we should address.
```

The `/analyze` skill treats this as a formal report, its level for a comprehensive investigation with methodology, caveats and recommendations. It specifies five parts for Claude to deliver:

- An executive summary with key takeaways
- A methodology section explaining the approach and data sources
- Detailed findings with supporting evidence
- Caveats, limitations and data quality notes
- Recommendations and suggested next steps

Leaders who want the takeaways can read the executive summary, and her own team can work from the findings and next steps.